Last spring a craft brewery's IT lead suspected that an encryption key had leaked, rotated it, and closed the ticket. The inventory agent's server, self-hosted Claude Managed Agents, is now due for an upgrade, and one gap is still open.

Anyone holding the earlier encryption key together with an old backup can still sign workers' tokens. The signing key itself must be replaced, during the upgrade and right after the database backup.

First confirm that every server has stopped. On Docker Compose, stay in the old Compose directory and run `docker compose stop cma-server`; the service is `cma-onprem` on 0.15.0 or earlier. Then run this statement in the database:

```sql
DELETE FROM store_config WHERE key = 'worker_token_key';
```

No manual key generation follows. The new release creates another signing key when it starts.